**After I added a `pattern` to a string field in my schema, it stopped showing up gradually in the stream from Claude. Did the constraint cause that?**

It may well have. Streamed JSON outputs (`output_config.format`) on the Claude API usually deliver a long string word by word after its first 200 bytes, but certain values can arrive in a single piece:

* Strings whose schema uses `pattern`, `format`, `const`, or `enum`
* Lists of strings or lists of numbers
* Any long string, when you run on Amazon Bedrock or on Claude Models on Google Cloud (Google managed)

Your field now falls in the first group. Write the display code so that it copes with a complete value appearing at once as well as with gradual delivery.